**Matching a Zoom Contact Center scenario to its credential**

A developer setting up a scheduled callback, or a campaign/web-tag scenario, in Zoom Contact Center needs an `apiKey`. Someone building a chat, video or ZVA channel needs an `entryId` instead. For a Contact Center app built to run in the Zoom client, the app credentials and OAuth setup should be validated in Marketplace. These pairings come from the required-credentials step of the Contact Center 5-Minute Preflight Runbook in the partner-built Zoom plugin, published in Anthropic's knowledge-work-plugins GitHub repository.